**Well-formed but wrong: one failure path for both**

Suppose a `get_weather` call streams in as a parseable object that lacks the required `location`. A manual Claude API tool loop should respond exactly as it would to invalid JSON and withhold the tool. Detecting the problem is the loop's own job when `eager_input_streaming: true` has switched off server validation for the tool. Python code does it with explicit type checks or a pydantic model, and TypeScript code does it with `schema.safeParse(block.input)`, where `block` is the `tool_use` block and `schema` describes the tool's input.